Claude Science app work added to Claude from another account or organization leaves three things behind: memories about the user, websites the user allowed, and skills the user published. To add the memories, sign in to the account and organization they were used with before adding at claude.ai/move-claude-science. On Pro, Max, or Ultra, the same sign-in is how allowed websites are added.